**Handover note for the next maintainer of our Rust reporting tool**

You are inheriting a small command-line program that talks to Claude through the Anthropic Rust SDK, published as the `anthropic` crate. The SDK is async and currently in beta. The first thing to understand is why we turned on two Cargo features, which are named switches that add optional parts of a crate.

Each switch is turned on the same way. You type `cargo add anthropic --features <feature>` and put the feature's name where the placeholder is. Our two commands were these:

```bash
cargo add anthropic --features admin
cargo add anthropic --features schemars
```

The first line is there because the tool calls the Admin API, and `admin` is the feature that adds that API to the SDK.

The second line supports structured outputs, where Claude's reply follows a JSON schema that we supply. Our report rows already exist as Rust types, and with `schemars` on, the SDK derives the JSON schema from those types, so we do not keep a hand-written schema beside them.

If you later need something else, the same pattern accepts other names, for example `test-util` for a mock client or `native-tls` for the system's TLS library. Keep in mind that the feature table in Anthropic's Rust SDK guide shows only some of the features. The others are listed in the crate's reference at https://docs.rs/anthropic, so look there before deciding that an option does not exist.